The agent toolset in Claude Managed Agents includes web search, and adding the toolset is enough to have it switched on, since it is enabled by default. Two kinds of settings can be placed on the toolset's `web_search` entry: domain lists and `user_location`. Three options are absent in Managed Agents, namely `max_uses`, `citations` and `cache_control`. The Messages API works differently, requiring a `web_search` tool in the request's `tools` and accepting `max_uses` on it.